**Two fixes I'm about to try: resend, or strip one block**

*Claude Haiku 5.5, Claude API, 400 "bound to a different conversation". Which of those is the better bet?*

Neither works. The error comes from preserved thinking's prefix check, which found that content before a thinking block changed after Claude produced it. Resending submits the same history with the same change in it, so the result is another 400. Stripping the block that the message names falls short too: the error text suggests removing it, but taking out that single block isn't enough.

What gets requests through is setting `thinking.block_binding.prefix_mismatch_behavior` to `"drop_block"` with the beta header `anthropic-beta: thinking-binding-controls-2026-08-01`. If your requests turn thinking off, or you removed a secret, personal data or injected text, remove the thinking by hand instead.